Because the Messages API reads an async call's state only from the conversation and keeps no connection open during a wait, every request carries the complete history and unchanged tool declarations. Consider a coding agent on Claude Opus 4.8 or newer whose `run_tests` job has ended. Its third request repeats the user's task, the `run_tests` call, the running result (`status: "running"`), and Claude's text with its `wait` call, then adds a `user` message holding the wait result and the test outcome. Those five entries form the `messages` array, and `tools` still lists `run_tests` and the wait tool.